Sections 8-11 of a draft clinical protocol and its sample size results are saved in separate files by Anthropic's clinical-trial-protocol skill. The protocol text goes to `waypoints/04_protocol_operations.md` and the calculation results go to `waypoints/02_sample_size_calculation.json`. Completion of step 4 is then noted in `waypoints/02_protocol_metadata.json` and `waypoints/intervention_metadata.json`. The subskill responsible for these two new files and two updates is Step 4, described in `04-protocol-operations.md` in the anthropics/life-sciences repository.